`parse::<T>()` on `client.messages()` is the structured outputs method of the Anthropic Rust SDK (beta), available with the `schemars` Cargo feature. It makes Claude reply with JSON that matches the given Rust type and deserializes that JSON. The type derives `serde::Deserialize` and `schemars::JsonSchema`, and the typed value is read from `reply.parsed_output?`.

```rust
// cargo add anthropic schemars serde --features anthropic/schemars,serde/derive
#[derive(serde::Deserialize, schemars::JsonSchema)]
struct Order {
    product: String,
    /// Unit price in dollars
    price: f64,
}

let reply = client.messages().parse::<Order>(params).await?;
let Order { product, price } = reply.parsed_output?;
```